To bill a linked customer with their own tokens rather than only as the operator service account, an OAuth app using Claude Platform Linked billing (beta) needs a fresh approval for `billing:attribution offline_access`. Two preparations come before that approval, in order. On the app's **Permissions** tab in the Claude Console, enable **Offline access** along with `billing:attribution`, which sits under **Billing**; then confirm that a default workspace is set for the app. This is the migration path for a customer who originally approved only the deprecated `org:billing_attribution` scope.